**Q: My editor autocompletes `Anthropic\GoogleCloud\Client`, so I grabbed that. A colleague says our Claude access on Google Cloud is managed by Google, not Anthropic. Did I import the wrong thing?**

You did. In the Anthropic PHP SDK, Claude Models on Google Cloud (Google managed) goes through `Anthropic\Vertex\Client`. Build it by calling the static constructor `::fromEnvironment()` on that class.

The class you imported, `Anthropic\GoogleCloud\Client`, is real but serves the other offering: Claude Models on Google Cloud (Anthropic managed). That one is in beta and is created with `new` and a workspace ID. The namespace tells them apart: `Vertex` is the Google managed offering, and `GoogleCloud` is the Anthropic managed one. Change your import to `Anthropic\Vertex\Client` and switch the construction to `::fromEnvironment()`.